**Blocking redirects, subresources and page-started navigation**

Redirects, subresources and navigations begun by a page are not submitted to the URL policy of the Anthropic Python SDK's `browser_toolset_20260801` (on `client.beta.messages`). Covering them is the driver's job. Save the policy in the constructor with `self._policy = options.get("url_policy")`, because the toolset offers no accessor, and invoke it for each intercepted request. Any exception means the request is aborted. An async policy must be awaited or it blocks nothing. A blocked page-initiated navigation is then reported as the state change `BetaNavigationRefused()`.

```py
async def _allowed(self, url: str) -> bool:  # your helper, for an async policy
    try:
        await self._policy(BetaURLContext(), url)
    except Exception:
        return False  # abort; report BetaNavigationRefused() if the page started it
    return True
```